A support lead combined an imported claude.ai project with his same-named project in Claude Desktop on third-party (3P), using **Merge into existing**. Claude isn't applying the tone rules from the imported project, and the project now opens without its project chat.

The imported instructions are waiting for his review. After a merge, they're shown in the existing project, and Claude keeps following the project's own instructions. It follows the imported ones only after he accepts them. In the notice on the project's page, he clicks **Use as is**, or clicks **Review instructions** to edit and save them. Until then, a project that has a project chat opens without it.

If his existing project had its own instructions, this review needs Claude Desktop 20.10192.0 or later, because earlier versions delete the imported ones in the merge.